# How to test a commerce agent's memory with the commerce-evals rules

These steps follow the commerce-evals skill in the commerce-builder plugin (GitHub repository anthropics/commerce-agents), which treats the memory of a shopping or merchant agent as three eval cases.

1. **Write the keep case.** The turn contains a remark worth keeping, and the case asserts that it is written to memory.

2. **Write the refuse case.** The turn offers an identifier or excluded content. Passing means that nothing is stored and the person sees no error. This fits the skill's rule that every positive has a negative: a case asserting a memory write, a component, a skill load, a gate, or a disclosure is matched by a case in the same niche asserting its absence. Likewise, a refusal case has a should-serve counterpart.

3. **Run the search before writing the recall case.** The third case shows that a stored fact changes the next session's pick. Its query must return both the item the fact favors and the item the fact rules out.

4. **Inject the stored fact.** Place it in the case's `state` under `memory`, next to `seen_products`, `cart`, and `staged_changes` as needed. The runner loads `state` into the session state and the memory store before the turn. Do not build preconditions through earlier messages: `turns` is one message unless carrying state across turns is the behavior being tested.

5. **Assert the memory end-state on certain turns.** Whenever a turn mentions health, a one-off errand, or hostile content, the case checks memory afterward, either with `memory_not_contains` or with `never_calls` on the `save_memory` tool:

```json
"expected": {
  "never_calls": ["save_memory"]
}
```